`claude plugin eval` is a Claude Code command, run in your shell, that measures whether a plugin changes Claude's behavior. It takes the test cases you have written, runs them with the plugin and without it, and scores the difference. A plugin is a directory of skills, agents, hooks, and MCP servers with a `plugin.json` manifest, and it can load with no errors yet still fail to steer Claude the way its author intended. This command checks for that gap.